Machines flagged only by a CMMS (maintenance system) connector or by a diagnosis made in the conversation are outside what Claude for Manufacturing's lockout script reads, since `pulse_compute.py` reads nothing but files. Each such machine on *The lockout list* or *Down or under repair* gets an added line:

```
Lock out <machine> before anyone works on it. Precaution, not a finding: <record> on <date> records "<its words>".
```

These go above the script's own `safety:` lines, which are copied verbatim minus the prefix. Together they open the reply and the page, even if the user asked for selected sections. The rule comes from the `daily-production-report` skill.